**Our computer-use runs go on for ages and take screenshots constantly. Should we prune images or just let the server summarize?**

Prune, says the README of the computer-use-best-practices quickstart in Anthropic's claude-quickstarts repository: long, screenshot-heavy tasks are where pruning wins. When the images alone would carry you past the token threshold that triggers server-side summarization, one inexpensive rollover every `cfg.image_prune_interval` images is much cheaper than letting summarization fire. A rollover is the periodic drop in kept screenshots under the `"interval"` strategy.

Latency differs most in this case too. The summarization sub-call has to generate output tokens, which is slow, so a rollover is dramatically faster than a summarization even when the two are close in dollar cost.